To see when users issue themselves personal access tokens for the Claude Security API, and when those tokens expire, query the Compliance API feed at `GET /v1/compliance/activities`. The record of each creation never contains the token. What it offers is a tagged identifier in `token_id` (for example "sctk_...") and, optionally, an expiry in `expires_at`, formatted as a date-time. These records have the type `claude_security_access_token_created`.